**Q: How do I archive one of my vaults through the Claude API? Is it a DELETE or something?**

Archiving uses POST. The Claude API has a beta endpoint called Archive a Vault, and you call it by sending a POST request to `/v1/vaults/{vault_id}/archive`, putting the ID of your vault where `{vault_id}` appears. The action is named by the `/archive` segment at the end of the path. A vault here is the Claude API object that stores credentials for agents to use during sessions.

```
POST /v1/vaults/{vault_id}/archive
```

Against the main API host, the full URL for a vault whose ID is `vlt_011CZkZDLs7fYzm1hXNPeRjv` would be `https://api.anthropic.com/v1/vaults/vlt_011CZkZDLs7fYzm1hXNPeRjv/archive`.